Keeping an Enterprise Frontier Safeguards (EFS) S3 bucket and KMS key while taking them out of Terraform's management starts with `terraform state rm` on every such resource. Simply cutting a block from Anthropic's setup file has the opposite effect, because the following apply destroys the resource. The safeguard that rejects deleting or replacing plans for the key, bucket, bucket settings and bucket policy works only while those blocks are present. It is the lifecycle setting `prevent_destroy`.